Settings > Account in Claude usually shows a member of a Team or Enterprise plan whom to ask for help inside their own organization. It lists the organization's internal help contact if the Owners have named one, and otherwise the Primary Owner. Members should contact their organization first about access, seats or features that the organization manages, such as turning on a feature or adding a seat.